**"Is this number good or bad?"**

Amara founded a booking app for fitness studios, and an investor has just asked how her retention stacks up. She has her own figures but no yardstick to hold them against, so she looks for a Claude plugin that deals with benchmarks, meaning reference points for comparison.

The ChartMogul plugin in the Claude marketplace lists four tools with that word in their names: `benchmarks`, `benchmarks_metadata`, `benchmarks_segmented` and `account_retention_for_benchmarks`. They belong to ChartMogul's MCP server, which ChartMogul says gives AI assistants secure access to subscription analytics and customer data. Of the four, `account_retention_for_benchmarks` is the only one whose name mentions retention, the subject of the investor's question. Amara can add the plugin with the "Add to Claude" button on its marketplace page.